**My status line reads `prompt_cache.last_miss_cause` and gets `null`. That means my Claude Code session has had zero cache misses, right?**

Not necessarily. The object is `null` in two situations. The first is the one you're thinking of: the session hasn't had a prompt cache miss yet. The second comes later: a miss happened, but Claude Code couldn't identify a cause for the most recent one, so the object goes back to `null` even if an earlier miss had a diagnosed cause. To tell the two apart, check `prompt_cache.last_miss_at`, which is `null` only while the session has no misses. The `last_miss_cause` field needs Claude Code v2.1.260 or later, and your script should handle the null case.